One variant of a pub-quiz question generator scored almost perfectly, and the developer suspects that its prompt contains answers from the eval set. They want teammates warned, but they hesitate to mark it, fearing that it will vanish from the comparison before anyone investigates.

Marking it is safe. In the state behind Claude Platform's hillclimb report, a variant (one candidate compared with the baseline) can carry `suspicious.note`:

```json
"suspicious": { "note": "Prompt may contain answers from the eval set." }
```

The report then places a WARNING badge on that variant, and hovering over the badge reveals the note. The effect is purely visual: the variant keeps its place in every table and chart. The reverse also holds, so anyone hoping to hide a doubtful variant should know that this flag does not exclude it.